**`scripts/lint-tool-scope.py` and cookbook documentation**

`scripts/lint-tool-scope.py`, in Anthropic's `claude-for-legal` repository, covers documentation as well as tool assignments, according to the repository's `CLAUDE.md`. The second of its two rules for managed-agent cookbooks says that the security table in a cookbook's README and the comments in `agent.yaml`, the orchestrator file, must match what the YAML actually grants. The guidance puts it directly: "Don't claim a tool a subagent doesn't have." It is run from the command line:

```bash
python3 scripts/lint-tool-scope.py
```